**Storage is tight. Could I save only grades during eval runs, then regenerate transcripts for whichever cases fail?**

Not for hill-climbing a Claude-powered app, where you rerun a fixed eval after each change and read the failures. Every run must save four things for every case: the full transcript, `model`, `usage` and the grade dict (the grader's result for that case). Regenerating a transcript later means a second model call, and that call produces a different sample from the one that earned the grade. You would then be diagnosing a conversation that was never scored. The `/claude-api hillclimb` flow requires a case's transcript and score to come from the same model call, so write the transcript out during the graded run.